**Worked example: three endpoints of a recipe app, three effort settings on Claude Opus 4.8**

A recipe app calls Claude Opus 4.8 through the Claude API from three places. Each gets its own value of the effort parameter, which exchanges intelligence for speed and lower cost.

*Unit conversion.* Users ask how many teaspoons make a tablespoon. The task is short, scoped, latency-sensitive and not intelligence-sensitive, which is what `low` is reserved for.

*Bulk recipe summaries.* Thousands of summaries make this endpoint cost-sensitive. It uses `medium`, which reduces token usage while trading off some intelligence.

*Weekly meal planning.* Quality matters most here, so the planner uses `high`, the level that balances token usage and intelligence.

Two behaviors follow from these choices. Claude Opus 4.8 respects effort strictly, especially at the low end, so at `low` and `medium` it does what was asked and does not extend the request. That helps latency and cost on the first two endpoints. Response length also varies, because Claude Opus 4.8 has no fixed verbosity and sizes an answer to its estimate of the task's complexity. A lookup usually gets a short reply and open-ended analysis a much longer one, so a screen that depends on a certain length or style might need prompt tuning.

Later the conversion endpoint starts receiving requests to rescale a whole menu under several constraints. Moderately complex tasks at `low` carry some risk of under-thinking. The preferred fix for shallow reasoning is raising effort to `high` or `xhigh`, not prompting around it. If latency forces the endpoint to stay at `low`, the team adds:

```text
This task involves multistep reasoning. Think carefully through the problem before responding.
```